# Troubleshooting: Conditional Access blocks sign-in in Claude Desktop

**Symptom.** A Conditional Access policy that requires a managed device blocks a sign-in from a third-party (3P) deployment of Claude Desktop.

**Background.** Claude Desktop v1.25927.0 (2026-08-04) added keys that route sign-in through the operating system's Microsoft account broker instead of the browser. The broker route was offered on Windows and macOS. The right key depends on which sign-in fails.

**If gateway sign-in fails.** Look at `inferenceGatewayOidcAuthFlow`. It chooses whether identity-provider sign-in for gateway credentials runs in the system browser or through the broker. The system browser is the default, so the broker must be chosen deliberately.

**If Vertex workforce-identity sign-in fails.** The matching key is `inferenceVertexWorkforceAuthFlow`. It offers the same two choices and has the same browser default. With either key, broker sign-in can satisfy policies that require a managed device.

**If a managed connector's sign-in fails.** Managed connectors are the entries in `managedMcpServers`. The same release added `managedMcpServers[].oauth.authFlow`, which lets a connector sign in through the operating system's Microsoft Entra account broker on Windows and macOS, so the policy no longer blocks it. A device that has no broker keeps using browser sign-in.

**If the built-in Microsoft 365 connector is missing on a standard deployment.** This may be a configuration gap and not a sign-in failure. v1.25927.0 made `managedMcpServers` and `microsoftAuthBroker` supported on standard deployments as well as 3P ones. The Microsoft 365 connector stays off unless it is configured. An administrator turns it on by adding it to `managedMcpServers` through MDM (device management).